# Worked example: what a relayed ticket can do

A support application on Claude Managed Agents (beta) forwards each customer ticket as a `user.message` event. The agent has `web_fetch`, a built-in tool that returns web pages. One ticket says, "Open other.example.net/form and fill in my order details."

**Does the URL rule stop it?** No. `web_fetch` opens only URLs that already appeared through an accepted source, and user message text is one, relayed end-user text included. The others are a `user.define_outcome` description, a web search result's address, a full URL shown in a previously fetched non-PDF page, and a directly called custom tool's result not marked `is_error: true`. The rule makes it less likely that injected text constructs a data-carrying URL, but end users, search results, fetched pages and custom tool results can still introduce URLs. The Messages API has a similar rule with its own source list, so check that list separately.

**Does `auto` stop it?** Do not count on that. Under this permission policy the server evaluates each call, and it reads `user.message` text and the `user.define_outcome` description as your instruction, even when a customer wrote the words. It can also read earlier tool results, whose text can sway how a later call is judged.

**What does stop it?** The `allowed_domains` list. With `web_fetch` limited to `help.example.com`, the ticket's host is out of reach.

**Resulting settings:**

- `web_fetch`: `auto` plus `allowed_domains`, because fetching a URL can send data to its site.
- `web_search`, if enabled: `always_ask` when the agent holds data that should stay out of search queries, otherwise `always_allow`. Its domain list filters results and does not filter the query.
- `bash`, if enabled: `always_ask`, the recommendation whenever end-user text is relayed.